J.Crew's Style Advisor uses Claude to offer a more personalized way to shop online, showing complete looks instead of individual products. It was described as new in an article dated Nov 12, 2026 on Anthropic's Claude enterprise announcements page, titled "J.Crew brings its signature approach to styling to life with Claude".